**Design note: where copies of a transferred file live**

Claude's file transfers with connectors (beta; rolling out gradually on Pro, Max, and Ultra, and owner-enabled on Team and Enterprise) can leave a file in several places, each governed by its own rules.

*The chat or session.* A file attached or saved in a chat or cloud session stays with it. Retention and deletion follow Anthropic's data retention practices for consumer plans or for Team and Enterprise plans. A file that Claude Code saves to your computer is stored on that computer.

*Anthropic's servers.* Files pass through them in transit. Anthropic keeps a temporary encrypted copy of files you send, and may keep a temporary copy of some images and videos for safety scanning. The scanning copy survives deletion of the chat or session. It is typically deleted within two weeks, unless safety or legal reasons require keeping it longer.

*The connected app.* The app handles the file under its own terms and privacy policy, or under your organization's agreement with it. Deleting the chat or session in Claude doesn't remove the file from the app. Photos and videos may include other metadata, such as where they were taken.

*The record of the transfer.* For Enterprise plans with the Compliance API enabled, the activity feed usually records sent files, while saved files may not be recorded.

Incoming files carry a different concern. Text inside a file from an app can be written to mislead Claude, which is why you should connect only apps that you trust.